# Questions and answers: the `mcp` gem in a Ruby client

**What do I install to write a Model Context Protocol (MCP) client in Ruby that talks to Claude?**
Make a directory with `mkdir mcp-client`, enter it with `cd mcp-client`, and generate a Gemfile with `bundle init`. A single command, `bundle add anthropic dotenv mcp`, adds the three dependencies that the MCP client tutorial uses. The main file is `client.rb`, created with `touch client.rb` on macOS or Linux and with `new-item client.rb` in Windows PowerShell.

**What goes at the top of `client.rb`?**
The file requires `"anthropic"`, `"dotenv/load"`, `"json"` and `"mcp"`. It then defines a class named `MCPClient`, whose `initialize` method starts `@mcp_client`, `@transport` and `@anthropic_client` at `nil`.

**How is the stdio connection opened?**
Build a transport from the launch command and the server script's path, hand it to a client, and connect:

```ruby
transport = MCP::Client::Stdio.new(command: command, args: [server_script_path])
client = MCP::Client.new(transport: transport)
client.connect
```

**How do I find out which tools the server has?**
Call `tools` on the connected client; `client.tools.map(&:name)` gives their names. Claude receives each tool as a hash with three keys:

```ruby
client.tools.map do |tool|
  { name: tool.name, description: tool.description, input_schema: tool.input_schema }
end
```

**How is a tool executed?**
Use `call_tool` with the `name:` and `arguments:` keywords, filled from Claude's tool request (`tool_use` below). The output and the error flag are then read with `dig`:

```ruby
result = client.call_tool(name: tool_use.name, arguments: tool_use.input)
output = result.dig("result", "content")
failed = result.dig("result", "isError") == true
```